prompt-review is a skill shipped in the Synthflow plugin for Claude, the plugin that links Claude to the Synthflow AI voice-agent platform. It examines a voice-agent prompt before deployment. The check covers four areas: contradictions in the prompt, missing context, tool/action alignment, and escalation gaps. It is the pre-deployment counterpart to call-review, the plugin's other skill, which audits calls an agent has already handled.